**I think I've spotted a security hole in one of Anthropic's systems. How do I report it properly?**

Start with Anthropic's Responsible Disclosure Policy. It includes a section titled "How to Submit a Report," and Anthropic asks anyone reporting a security vulnerability to review the policy. The company says it appreciates security researchers who act in good faith when they identify and report potential vulnerabilities.

Check which kind of finding you have before you begin. If it is a model safety issue in Claude, such as a jailbreak, a prompt injection or a harmful output, it belongs in the Model Safety Disclosure Program on HackerOne. A security vulnerability follows the Responsible Disclosure Policy.